**Sending more tasks to a project without retyping its path**

Tomás leads a mobile team and has Claude Code jobs running in `ios-app`, `android-app` and `api`. Each time he thinks of another task for `android-app`, he closes his overview, changes folders and opens it again.

Agent view, the research preview screen that `claude agents` opens for managing background sessions, makes this unnecessary. Its list can be grouped by state or by directory, and `Ctrl+S` switches between the two. When it is grouped by directory, dispatching sends the prompt to the selected row's directory. Tomás presses `Ctrl+S`, selects the `android-app` group, types a prompt such as `fix the crash on the settings screen`, and presses `Enter`. The new background session runs in `android-app`, and he never types the path.